**From a generated file's ID to a file on your machine**

Suppose a nightly Ruby job ends up with the ID of a file Claude produced and has to keep it locally. The job picks its own destination first, since the file's own name should not be used as the location. It then fetches the file from the Claude Files API, reads it and writes it in binary mode. In the Anthropic Ruby SDK (version 1.64.0 or newer, header-free since the API left beta), those steps are `client.files.download`, `.read` and `File.binwrite`.

```ruby
path = "nightly/latest.dat"
data = client.files.download(file_id).read
File.binwrite(path, data)
```